# Decision guide: DNS errors when Claude Code signs in to a Claude apps gateway

During `/login`, Claude Code resolves the hostname of your organization's Claude apps gateway and inspects the result. Match the message to decide what to change.

**Did the name resolve at all?** `Could not resolve gateway host <host>` means the machine can't look up the gateway's internal DNS name, usually because it is off the corporate network. Connect to the network or VPN and run `/login` again. The similar `Could not resolve the configured HTTP proxy` concerns the hostname in `HTTPS_PROXY` or `HTTP_PROXY`; reconnecting usually fixes it, and otherwise the proxy URL needs correcting.

**Did it resolve to something public?** Every address returned must be private, and a single public one produces `Gateway hosts must be on your organization's private network; <host> resolves to the public (or unrecognized) address <ip>`. Dual-stack names, which carry both IPv4 and IPv6 records, are a frequent cause, and AWS internal dual-stack load balancers are among them because they return public-range AAAA addresses. Choose one remedy:

- Drop the public-range record.
- Serve a separate internal-only DNS name.
- If the address is public space your organization owns and uses internally, declare that block in the `gatewayInternalNetworks` managed setting.

**Did you declare a block?** The rule then changes from "all private" to "all inside that one IPv4 block", and private and IPv6 addresses get no exemption. A second site or an IPv6 record on a dual-stack name triggers `Every address for gateway host <host> must be inside its declared network <block>, and it also resolves to <ip>`. On developer machines, publish only in-block records for the gateway name, or serve a separate internal-only name.